**Shared basics plus extras for one team**

A member ends up with web search, memory, Cowork, and Claude Code even though no single role lists all four. The first two come from "Standard Access," assigned to the "All Users" group, and the other two come from "Developer," assigned to "Engineering." Claude Enterprise custom roles add together by design, so common features can live in one base role while further roles supply particular capabilities and admin permissions. This pattern is the layered approach.